**Content scanning: assume it is on unless you know otherwise**

Content scanning can block a plugin version, and the Plugins API has no field that reveals whether it is switched on. Treat a result other than `pass` or `warn` as blocking unless you know that scanning is off. If it is off, a scan normally blocks nothing and you can go on with the version. The result remains stored, though, and it counts from the moment someone turns scanning on.